Mixed traffic calls for a split. If employees' coding help and an externally used product run through the same organization, and you're getting Enterprise Frontier Safeguards (EFS, in beta on Claude Platform), the internal part should end up in its own **Internal use** organization. The Verification Portal can set one up or link one for you, and the connection between the pair is permanent either way. For the original organization with both uses, the answer to select is **Customer use**.